An incident-review tool loads a large bundle of server logs once, caches it, and lets engineers question Claude about it all afternoon. The team would like to turn the model's workload up and down per question, but their model lacks per-message effort, the feature that changes the level through a `system` message while preserving the cache. In that position, the effort level should be chosen at the start of the session and left alone. The remaining option, a new top-level `output_config.effort` on a later Messages API request, shapes the rendered prompt and can invalidate cached prefixes from earlier turns. In Python, the tool can fix the value once and pass it as `output_config` on every call in the session:

```python
session_output_config = {"effort": "high"}
```